A real estate agent receives his Claude login email, clicks the link, and lands on an error. He is about to request the email a fifth time.

A better first step is to take note of the error message, because it decides what comes next. If he is creating an account or logging in for the first time and the message mentions his phone number, the issue is phone number verification, covered in the Claude Help Center article "Verifying your phone number."

For any other failure of the link or verification code, he visits the Claude status page to look for known service disruptions or maintenance. If it shows an ongoing system-wide incident, it is best to wait until service is restored before troubleshooting further.